**Indirect prompt injection: what Claude Sonnet 5.5 guards against and the side effect**

Indirect prompt injection is an attack in which malicious instructions reach a model through tool results or other content it reads while doing a task, not from the user. Claude Sonnet 5.5 is trained to resist it. That training has a side effect that agent builders should expect: the model sometimes takes a genuine message from the user for a possible injection.